How does a PHP loop tell that Claude wants a function run, and what should it do when Claude simply answers? That question comes up for a developer whose bakery-supply ordering bot builds its own results from a catalogue search.

With the PHP SDK's tool runner (beta), each iteration yields a message from Claude. A tool call is a block in `$message->content` that is an instance of `\Anthropic\Beta\Messages\BetaToolUseBlock`.

```php
foreach ($runner as $message) {
    $toolResults = [];
    foreach ($message->content as $block) {
        if ($block instanceof \Anthropic\Beta\Messages\BetaToolUseBlock) {
            $toolResults[] = [
                'type' => 'tool_result',
                'tool_use_id' => $block->id,
                'content' => $searchDocuments->run($block->input),
            ];
        }
    }

    if ($toolResults !== []) {
        $runner->pushMessages(
            ['role' => 'assistant', 'content' => $message->content],
            ['role' => 'user', 'content' => $toolResults],
        );
    }
}
```

`pushMessages()` flags the runner's state as mutated and replaces its automatic append for that turn. When Claude called no tool, `$toolResults` stays empty. Skip the call in that case and leave the state untouched so the loop exits.